**List API Keys and Retrieve API Key (Admin API)**

List API Keys and Retrieve API Key (Admin API) are two GET endpoints of the Claude API under `/v1/organizations`. The first lists API keys. The second retrieves information about a single API key in the caller's organization, looked up by its ID, which replaces `{api_key_id}` in the path, and it requires an Admin API key.

```text
List API Keys                 GET /v1/organizations/api_keys
Retrieve API Key (Admin API)  GET /v1/organizations/api_keys/{api_key_id}
```